A Zoom Video SDK for Web app can distinguish a user's own audio action from one made by the host. When the host mutes all participants the value is `passive(mute all)`, and when the host mutes the local user specifically it is `passive(mute one)`. A host unmute of the local user is reported as `passive`, and a user action as `active`. These values appear in `source`, an optional field of the `current-audio-change` payload.

```typescript
client.on('current-audio-change', (payload: {
  action: 'join' | 'leave' | 'muted' | 'unmuted';
  type?: 'computer' | 'phone';
  source?: MutedSource | LeaveAudioSource;
}) => {});
```